**Tried to adjust the budget on a Bedrock Managed Agents session and got a 400. What does the endpoint check?**

When you send a budget object to the beta Update Session endpoint on Amazon Bedrock (`POST /anthropic/v1/sessions/{session_id}`), two checks can reject it with a 400 error. First, the object's `max_list_cost` must be above the list cost the session has already consumed; a value equal to or below that amount fails. Second, the object fails if the session has used a model that has no list price. Sending `"budget": null` skips both checks. On a session that has a budget, null removes it, and a removed budget can't be re-added. On a session with no budget, null changes nothing.